Five seconds is how long Inference hooks (Claude Enterprise) wait by default for your AI security server to allow or deny a prompt, measured across the whole exchange. A later answer gets the same treatment as a server that can't be reached. The wait can be anything between 1ms and 10,000ms, and the right choice is the lowest figure the server dependably achieves. The control is named **Prompt verdict timeout (ms)**. Its location is under **Check prompts and tool calls**, or under **Failure handling** when the settings page doesn't show that switch.